**The `anthropic.com/role=server` label in log commands**

`anthropic.com/role=server` is the label selector used to read self-hosted Claude Managed Agents logs on Kubernetes. It first finds the server's Deployment name, which is stored in `$server`, and then selects each server's log. Run everything in one terminal:

```bash
server=$(kubectl -n cma-server get deployment -l anthropic.com/role=server -o jsonpath='{.items[*].metadata.name}')
echo "$server"
kubectl -n cma-server logs job/$server-migrate
kubectl -n cma-server logs -l anthropic.com/role=server --prefix --tail=20
```

If `echo` prints nothing, check that `kubectl` points to the right cluster. The third command shows the migration log, and the fourth shows the end of each server's log. Swap in `--tail=-1` to search the whole server log.